Writing the current file's name into a tool's description can cause Claude to prompt the user again whenever the file changes. The reason is that an approval saved for an app tool (a tool registered in an MCP App's view) belongs to the definition the user saw. Edits to the name, title, description, or input schema can bring the prompt back, and so can an edit to the server tool that opens the view. Values that vary belong in the tool's results, while the definition stays the same, which preserves a saved choice such as **Always allow**.